While writing a Model Context Protocol (MCP) client, Kofi searches the call arguments for any key with a matching name when filling in a parameter header, and sends an empty header when he finds nothing.

Both habits depart from the MCP Streamable HTTP transport, revision 2026-07-28. A server marks a parameter with `x-mcp-header` in the tool's `inputSchema` to have it mirrored into an `Mcp-Param-{name}` header. The client extracts the value by reading the instance value at the annotated property's exact path, the chain of `properties` keys leading to it. If no value is present at that path in the call arguments, the header is omitted.

Suppose `zone`, nested under `target`, has `"x-mcp-header": "Zone"`. Arguments `{"target": {"zone": "east"}}` produce `Mcp-Param-Zone: east`. Arguments `{"target": {}}` produce no `Mcp-Param-Zone` header, even if a `zone` key appears elsewhere.